**The `product` field in Get Project Usage rows**

`product` is an optional field on each row returned by Get Project Usage (`GET /v1/organizations/analytics/projects`), a beta analytics endpoint of the Claude API that reports activity per project in the new projects experience. The field names the product that the project's usage bills under. That assignment is made when the project is created and holds for the project's whole life. Calling the endpoint requires an organization on a Claude Enterprise plan and an API key with the `read:analytics` scope.